Code that still attaches beta headers to its file and skill requests keeps working, and code that omits those headers works too. Anthropic's changelog describes this as a result of two APIs leaving beta and becoming stable. The headers are no longer required on requests to either of these paths, which belong to the Files API and the Skills API respectively:

```
/v1/files
/v1/skills
```